When a browser video app gets nothing from the camera or microphone, there are three possible explanations to check: permission was refused in the browser, some other application is holding the device, or no such hardware is available. This list of causes comes from the troubleshooting guidance for the Zoom Video SDK for Web, which ships with the partner-built Zoom plugin for Claude in anthropics/knowledge-work-plugins.